**Q: We use Claude Platform on AWS. Do I just reuse the api.anthropic.com bearer-token request to read an eligibility list?**

No, both the host and the authentication differ. On Claude Platform on AWS, the beta Get Eligibility List request goes to a regional `aws-external-anthropic` host and is signed with AWS SigV4 using your AWS credentials:

```bash
curl https://aws-external-anthropic.$AWS_REGION.api.aws/v1/user_profiles/eligibility_lists/$ELIGIBILITY_LIST_ID \
    -H 'anthropic-version: 2026-10-21' \
    -H 'anthropic-beta: platform-efs-attestation-2026-11-05' \
    --aws-sigv4 "aws:amz:$AWS_REGION:aws-external-anthropic" \
    --user "$AWS_ACCESS_KEY_ID:$AWS_SECRET_ACCESS_KEY" \
    -H "x-amz-security-token: $AWS_SESSION_TOKEN" \
    -H "anthropic-workspace-id: $ANTHROPIC_AWS_WORKSPACE_ID"
```

Besides the version and beta headers, it sends your session token in `x-amz-security-token` and your workspace in `anthropic-workspace-id`. `ELIGIBILITY_LIST_ID` is the `elst_...` ID of the version to read. Only platforms that Anthropic has approved for this can call the endpoint.